**Which export formats can I request when downloading an Artifact?**

*Question:* Compliance API Artifact download: can I pass `tar` or `pdf` as a format? What query options exist?

*Answer:* No. The Download Code Artifact Content endpoint (`GET /v1/compliance/apps/code/artifacts/{artifact_id}/content`) has exactly one query parameter, `multi_file_format`. It is an optional string, and `zip` is the only value it takes. Either leave it off or send it like this:

```
GET /v1/compliance/apps/code/artifacts/cart_abc123/content?multi_file_format=zip
```

Although the parameter is optional in general, two Artifact types need it. A Claude Doc or a Claude Sheet requested without `multi_file_format=zip` returns a `422` with `multi_file_unavailable`. The same error appears when the latest version cannot be returned as a single file, so add the parameter when the error's message tells you to.